Every time Diego opens a session, his team's startup script runs, and on slow days he cannot tell whether anything is happening. Claude Code 2.1.271 improved the feedback for hooks such as this one. While a SessionStart, UserPromptSubmit, PreToolUse or SessionEnd hook runs, the spinner says that it is running and shows the elapsed time.

The release also gave him a way out when he has already typed something. If his prompt is waiting on a SessionStart hook, pressing Esc cancels that prompt. The two improvements differ in scope: the spinner message covers all four hook types, while the Esc cancellation was added for prompts held up by a SessionStart hook.